**My understanding is that the example PR review command in the command-development skill leaves the approve-or-reject call to me. Right?**

That's right. The example PR review slash command in the `advanced-workflows.md` reference of the command-development skill (plugin-dev plugin, Anthropic's `claude-plugins-official` repository) works through four steps. First it fetches the PR details. Second it reviews each file, checking code quality, verifying that tests exist and reviewing documentation. Third it runs checks, verifying that all tests pass, that there are no merge conflicts and that CI/CD succeeded. Fourth it provides feedback, summarizing issues found, suggested improvements and an approval recommendation. It then hands the decision to the user:

```markdown
Would you like to:
1. Approve PR
2. Request changes
3. Leave comments only
```